A portfolio manager asks for a write-up of a chipmaker's newest results and fears the AI will describe a quarter it remembers from training instead of the one just reported. The earnings-analysis skill in Anthropic's anthropics/financial-services repository guards against this in its timeliness checklist, which tells Claude to verify that all data comes from the latest quarter by searching for recent earnings. A separate item confirms that it did not rely on its knowledge cutoff, the point where its training information ends, and actively searched for current data. Two further checks apply. No outdated information may be included, and the earnings release date must fall within the last 1-3 months, not 6+ months ago. If the release behind the manager's draft were seven months old, it would fail that check.